**File mode for hook scripts in a ConfigMap on a Claude Code self-hosted runner**

*Hook scripts in a ConfigMap, mounted under `~/.claude/hooks/`. Anything special needed on the volume?*

One setting: give the volume `defaultMode: 0755`.

```yaml
defaultMode: 0755
```

This applies whenever a Kubernetes ConfigMap or Secret that holds hook scripts is mounted in the host config directory of a runner for Claude Code self-hosted environments, a public beta on Team and Enterprise plans. The host config directory is the folder that the runner copies each session's baseline config from, `~/.claude` by default. Seeding from such a volume works on Linux and needs Claude Code v2.1.339 or later. Mount it read-only, and leave credentials out of it, because sessions are able to read the files.